While cleaning up a language-learning app, a developer finds four lesson generators, each pinned to a different old model: `claude-1.0`, `claude-1.1`, `claude-1.2` and `claude-1.3`. She starts a lookup table to map each one to a modern successor and expects four different answers.

One entry is enough. When Anthropic deprecates a model, it names a recommended replacement, and for every Claude 1 model that replacement is the same: `claude-haiku-4-5-20251001`. The version number after `claude-1.` makes no difference.

The change is required, since the Claude 1 models were retired on November 6, 2024, and Claude API requests to them fail. She can set all four generators to `claude-haiku-4-5-20251001` and then run her sample lessons through each one, because testing the application with the new model shows how it performs on her own tasks.